Omar manages research operations at a manufacturing company, and a teammate has asked him to approve an add-on that lets AI agents browse the firm's data catalog. He assumes that anything listed on claude.com has been confirmed by Anthropic to work as described, and he wants to know if that is so.

The Claude marketplace page for the add-on, Informatica Catalog Discovery, says otherwise. It warns: "Only use plugins from developers you trust." The page gives the reason directly. Anthropic does not control which tools developers make available, and it cannot verify that those tools will work as intended or that they won't change. For Omar, the approval therefore depends on whether he trusts the developer of Informatica Catalog Discovery, the MCP server for exploring data assets in Cloud Data Governance and Catalog (CDGC).